**I assumed Claude for Government is just Claude Enterprise with a FedRAMP stamp, so same features, same phone app. Right?**

No. Claude for Government is Anthropic's FedRAMP High offering, but Anthropic says it is not at full feature parity with Claude Enterprise. Two gaps that Anthropic gives as examples are the lack of a web-based experience and the lack of mobile access. The product runs in the Claude Desktop app instead. It does include admin-managed connectors, Microsoft 365 among them, along with web search and skills. An agency comparing the two should expect Claude for Government to bring the FedRAMP High authorization that Claude Enterprise lacks today, without every feature that Claude Enterprise has.